**What goes in `<chart-digest>`, `<gateway-digest>` and `<client-digest>` in the MCP tunnel commands, and what if Anthropic's signing identity changes?**

Fill those placeholders from the MCP tunnel releases page, which lists the chart version and three digests for a Claude Enterprise MCP tunnel release. Each digest starts with `sha256:`. Use the same version and digests in the cosign check and in the later deployment steps.

Avoid looking them up in the registry. Older signed releases also pass the signature check, so a valid signature can't tell you that you picked the intended release. The releases page covers your second question too: if the signing identity changes, it gives the new value for cosign's `--certificate-identity-regexp` flag.